After two years of reviewing documentation for the Model Context Protocol (MCP) project, Jonas is worn out. He has started ignoring notifications because he fears that quitting needs a justification and would erase his name from the project.

Neither fear applies. Anyone may step down from any MCP role for any reason. Jonas does three things: he tells the WG Lead (working group lead), IG Facilitator (interest group facilitator), Maintainer or Core Maintainer he works with, he hands over his open work, and he moves to emeritus status. Emeritus role-holders keep their recognition in `MAINTAINERS.md` and in release notes. They hold no duties, so nobody expects further reviews from him. They also hold no privileges, so the rights that came with his role end when he steps down.